OIDC authentication errors in a workflow that runs Claude on GitHub point to a missing permission. Under the default GitHub App authentication, the Claude GitHub app cannot function without the OIDC token, so the workflow has to grant the permission that OIDC authentication requires:

```yaml
permissions:
  contents: read
  id-token: write # Required for OIDC authentication
```

The line that matters is `id-token: write`. The FAQ of the Claude Code GitHub Action, anthropics/claude-code-action, says it must be added whenever the default GitHub App authentication is in use.